**Reading a chat completion returned through Claude's OpenAI SDK compatibility layer**

Anthropic's OpenAI SDK compatibility layer lets an official OpenAI SDK send chat completion requests to the Claude API. It is intended mainly for testing and comparing model capabilities, and it works with every Claude model on the Claude API, by way of the Messages API. A response arrives in the OpenAI shape and can be read in three parts.

The outer part identifies the response. The top-level fields `id`, `object`, `created` and `model` are all fully supported.

The middle part is the `choices` array, which holds the generated answer. Its length is always 1, so the answer is at index 0 and no loop is needed. This matches the request rule that `n` must be exactly 1, with any other value returning a 400 error. Inside the single choice, five fields are fully supported: `finish_reason`, `index`, `message.role`, `message.content` and `message.tool_calls`.

The last part is `usage`, the token accounting. The counts `prompt_tokens`, `completion_tokens` and `total_tokens` are fully supported. The two breakdown fields, `prompt_tokens_details` and `completion_tokens_details`, are always empty.

This Python example calls Claude Opus 5.6 and reads from each part:

```python
import os

from openai import OpenAI

client = OpenAI(
    api_key=os.environ.get("ANTHROPIC_API_KEY"),
    base_url="https://api.anthropic.com/v1/",
)

response = client.chat.completions.create(
    model="claude-opus-5-6",
    messages=[{"role": "user", "content": "Who are you?"}],
)

print(response.id, response.model)
print(response.choices[0].message.content)
print(response.choices[0].finish_reason)
print(response.usage.total_tokens)
```